Five values describe a federated login when an Idira Secure Workload Access (SWA) workload supplies its JWT-SVID identity token to the Anthropic Python SDK through a function: the function itself, plus the IDs of the rule, organization, service account and workspace. The SWA example indexes the environment directly for three of those IDs and uses `.get` for the workspace.

```python
client = anthropic.Anthropic(
    credentials=WorkloadIdentityCredentials(
        identity_token_provider=fetch_jwt_svid,  # returns the JWT-SVID string
        federation_rule_id=os.environ["ANTHROPIC_FEDERATION_RULE_ID"],
        organization_id=os.environ["ANTHROPIC_ORGANIZATION_ID"],
        service_account_id=os.environ["ANTHROPIC_SERVICE_ACCOUNT_ID"],
        workspace_id=os.environ.get("ANTHROPIC_WORKSPACE_ID"),
    ),
)
```

The object that bundles them is `WorkloadIdentityCredentials`, imported from `anthropic`.